**Claude tried to run the tests in the wrong folder**

A QA engineer, Lucia, asks Claude to run a test suite. Her Claude Code session is isolated in a worktree, yet the command would have run from the project's main checkout, and it was refused.

Claude Code's worktree isolation checks, which cover Bash, PowerShell, and Monitor commands, refuse a command in a worktree-isolated session when it would run in either of two places: the main checkout, or another worktree inside the main checkout. The message says that the command's working directory `resolved to the shared checkout` or `is in a different worktree`. "Shared checkout" there means the main checkout.

Lucia doesn't need to do anything, because the message tells Claude how to proceed. If she does want the tests run against the main checkout, she can run them herself in a terminal outside the session.